**Q: I teach high school history and have honestly never touched an AI chatbot. A colleague mentioned Claude Academy's "AI capabilities and limitations" course, but I assume it's for programmers. Should I take some intro tech class first?**

No preparation is needed. "AI capabilities and limitations" has no prerequisites, and it assumes neither a technical background nor any prior experience with AI tools. Claude Academy intends it for anyone who uses generative AI in work or study, or who is about to start, and wants to understand why it behaves as it does. Educators are among the named audiences, together with students, knowledge workers and team leads. All of them get the same core model, because the properties it describes don't change across use cases.